Nine of the ten lines look right to Fatima, a mobile developer reviewing the trusted-infrastructure list that Claude Code has proposed for auto mode's classifier. The tenth names a build server her team retired, and she is hunting for a way to untick just that one.

No per-entry choice exists. `/auto-mode-setup` scans in the background and then shows a draft that is accepted or discarded as a whole. To adjust single entries, Fatima accepts the draft, which Claude Code writes to `~/.claude/settings.json`, and then edits that file to remove the outdated line from `autoMode.environment`. Running `claude auto-mode config` afterwards shows the result.

The command is available on Pro, Max, Ultra, and Team plans from v2.1.228 (v2.1.233 on native Windows), and on Enterprise plans or with a Claude Console API key from v2.1.283.